The job you want done decides which Claude Code feature should link you to the world outside the terminal. To delegate self-contained async work and check on it later, use a cloud session. To start a task directly from a team conversation, use Claude Tag. For on-demand access to read or query a system, add a standard MCP server. Steering an in-progress session while away from your desk calls for Remote Control. When outside events such as chat messages or CI webhooks should arrive in the local session you have open, use channels, which are in research preview.